**Claude Sonnet 5 and mid-conversation system messages**

Claude Sonnet 5 does not support mid-conversation system messages, the appended `{"role": "system"}` messages that change instructions or tools while keeping the Claude API prompt cache. Developers on this model, or on any other model lacking the feature, have two options. One is to migrate to a model that supports these messages. The other is to edit the system prompt or tools directly, which invalidates the cache from that level on. The cache order is `tools` → `system` → `messages`.